London (May 20-21) and Tokyo (June 5-6) were the next cities and dates that Anthropic named for its developer conference when it recapped the San Francisco event on May 12, 2026. A live stream was promised for all keynotes and breakout sessions held on Day 1. The conference heading to those two cities was Code w/ Claude.